**A small edit won't save**

Hannah administers Claude for a publishing house and has listed about 150 skills with long descriptions. One afternoon she changes an unrelated setting in the Enterprise Admin Console, and the save fails with this message:

```text
The configuration as a whole: Must be at most 256 KiB as JSON.
```

The console stores at most 256 KiB for the whole configuration. That total includes Claude Desktop settings and permission policies along with the settings for Claude for Microsoft 365. Although "Skill bundles" accepts up to 200 skills, long skill URLs and descriptions can use up the space sooner, and a save that goes over the limit fails whichever setting was changed.

To get the save through, Hannah shortens skill URLs, shortens descriptions, or removes skills.